Some keys for the Claude Plugins API have no organization of their own, and such a key has to name the target organization on every List Plugin Versions request. Keys that are not parent-wide `read:org_audit` or `read:compliance_org_data` keys face a different rule: naming an organization other than their own produces a 404. The query parameter governed by both rules is `organization_id`. Claude Enterprise organizations are the only ones with this API, and enabling HIPAA readiness excludes an organization from it.